# How the `RecordingControls` component tracks recording state

The partner-built Zoom plugin in the anthropics/knowledge-work-plugins repository has a video-sdk skill, and that skill contains a cloud recording guide for the Zoom Video SDK for Web. The guide's React example is a TypeScript component named `RecordingControls`. It imports `VideoClient` and `RecordingStatus` from `@zoom/videosdk` and accepts two props, `client: typeof VideoClient` and `isHost: boolean`.

Three values live in React state. `status` starts as `RecordingStatus.Stopped`, while `canRecord` and `showConsent` start as `false`. The recording client, the object that carries the cloud recording methods, comes from `client.getRecordingClient()`. A single `useEffect` reads the initial status and capability from it and then listens for changes:

```typescript
useEffect(() => {
  setStatus(recordingClient.getCloudRecordingStatus());
  setCanRecord(recordingClient.canStartRecording());

  const handleRecordingChange = (payload: { state: RecordingStatus }) => {
    setStatus(payload.state);
  };

  const handleIndividualRecording = (payload: { state: string }) => {
    if (payload.state === 'Ask') {
      setShowConsent(true);
    }
  };

  client.on('recording-change', handleRecordingChange);
  client.on('individual-recording-change', handleIndividualRecording);

  return () => {
    client.off('recording-change', handleRecordingChange);
    client.off('individual-recording-change', handleIndividualRecording);
  };
}, [client, recordingClient]);
```

Each `recording-change` event copies `payload.state` into `status`. An `individual-recording-change` event opens the consent dialog only when its state is `'Ask'`. The cleanup function detaches both handlers with `client.off`, and the effect lists `client` and `recordingClient` as its dependencies.

The `status` value drives the recording indicator. When it equals `RecordingStatus.Recording` the indicator reads "Recording", and when it equals `RecordingStatus.Paused` it reads "Recording Paused". The `isHost` prop plays no part in that condition, so hosts and participants alike see the indicator, in line with the guide's advice to let participants know they are being recorded.